When a Claude Code plugin stays behind after the other plugins from its marketplace were updated together, look at how the marketplace defines it. If its entry sets a `headersHelper` command, or the plugin has a `command` source, the **Update marketplace** option in `/plugin` doesn't update it. Such a plugin needs `claude plugin update <plugin>@<marketplace>` in the shell or an update from its own view on the **Installed** tab.